Two ready-made connectors exist for the inventory software at a plastics plant, one from the vendor and one from an outside developer, and the IT manager must pick. The access ladder in the `custom-connector` skill of Anthropic's Claude for Manufacturing plugin puts these MCP servers on different rungs. Tier 1, a vendor-native or hosted MCP, is real-time, costs nothing to build beyond setup, and is maintained by the vendor. Its catch is that the plant inherits the vendor's scope exactly, including its limits. Tier 2, a community or third-party MCP, is also real-time and cheap, since the work is to evaluate and wire it. But nobody maintains it unless you fork it, and you own it the moment it breaks. Because the ladder stops at the highest rung that works, the vendor's server is the choice if it does the job.